Gustavo manages engineering at a company on Claude's Enterprise plan. Several engineers want to hand long coding jobs to Claude Code and shut their laptops at the end of the day. He needs to know which of them can.

The feature they want is a Claude Code cloud session, which runs in a cloud VM from a fresh clone of the repository and keeps going after the laptop closes. Cloud sessions are offered on the Pro, Max, Ultra, and Team plans. On Enterprise, access depends on the seat: users need a premium seat or a Chat + Claude Code seat. Gustavo should check each engineer's seat type against those two. An engineer with an eligible seat can start a session from the terminal with `claude --cloud` followed by a description of the task.